**My "keep three messages" trimming broke after adding async tools**

For months, on each threshold compaction (Messages API, beta `compact-2026-01-12`) I've replaced my list with the `compaction` block plus the last three messages. Now that async tools are in, what must change?

*Answer:* Add two checks before every replacement. First, was a tool call still running at the block, meaning its latest `tool_result` before the block has `status: "running"`? Second, does one of the last three messages contain a `tool_result` for a call made before them? If either answer is yes, the calls need the original messages: keep your list, append the response, and continue the request. Detect compaction by finding the block in the response rather than by `stop_reason`.